AgentCore Runtime sandboxes are where agent tools run in Claude Managed Agents for Amazon Bedrock, the AWS-operated service for building Claude agents that Anthropic announced in public preview. The sandboxes sit in the customer's own AWS account, and there is one container per session. Anthropic lists them among the AWS primitives that the service inherits.